# Reading the logs: credential warnings after the move to API version 2026-10-21

**A warning that appears once.** When a client has no credential in code and both `ANTHROPIC_API_KEY` and `ANTHROPIC_AUTH_TOKEN` are set, the Anthropic SDKs warn a single time and use the key.

| SDK | Where the warning goes |
|---|---|
| C# v13 | stderr |
| Go v2 | the SDK logs it |
| Java v3, through `fromEnv()` | `System.err` |

The key wins because the lookup stops at its first match in this order:

1. `ANTHROPIC_API_KEY`
2. `ANTHROPIC_AUTH_TOKEN`
3. `ANTHROPIC_PROFILE`
4. the workload identity federation variables
5. the active profile on disk

Go developers will recognize the order, which is unchanged from v1. Java developers who see the warning with only one variable exported should inspect the JVM's system properties, since `anthropic.apiKey` and `anthropic.authToken` count as the environment.

**An error that appears later than before.** A C# v13 client performs its lookup on first use. If `ANTHROPIC_PROFILE` names a profile that doesn't exist, the exception comes from the first request, whereas it used to come from the constructor. A clean startup log therefore doesn't show that the profile was found.

**A warning that has disappeared.** Go SDK v1 logged a warning for competing credentials, such as `option.WithAPIKey` together with `option.WithProfile`. That message no longer exists in v2, where two credential options on `anthropic.NewClient` make every request fail. `option.WithConfigQuiet`, whose job was to suppress the message, now behaves like `option.WithConfig` and is deprecated.